`egress.gateway_key_file` (`CMA_EGRESS__GATEWAY_KEY_FILE`) is a file path, and the file contains the key that the egress gateway presents to a self-hosted Claude Managed Agents server. Its companion, `egress.ca_cert_file` (`CMA_EGRESS__CA_CERT_FILE`), is the path of the PEM certificate of the gateway's certificate authority. Neither setting has a default, and both are required once `egress.gateway_enabled` is `true`. If the gateway is off, leave both unset, or the server doesn't start.